**Storing an ID for each Claude call, in case we report one later**

*Hi all! We keep a table of the calls our app makes, and I'd love a column that Anthropic can use to look one up. What value goes there, and can it be a plain `String`? We're on the Anthropic Java SDK.*

Store the value of the `request-id` response header, which is the ID to include when you report a request to Anthropic. To read it, ask for a raw response by adding `withRawResponse()` before `create`. The call then returns an `HttpResponseFor<Message>`, and its `requestId()` method gives you an `Optional<String>`, so unwrap it before saving.

```java
import com.anthropic.core.http.HttpResponseFor;
import com.anthropic.models.messages.Message;
import java.util.Optional;

HttpResponseFor<Message> message = client.messages().withRawResponse().create(params);
Optional<String> requestId = message.requestId();
String columnValue = requestId.orElse(null);
```

As usual, `client` is your `AnthropicClient` and `params` is the message request.